**The quickest Claude model in the Claude 3 era**

Among the Claude models compared on response speed during the Claude 3 era, the one rated fastest in latency was Claude 3 Haiku. That result appeared in a test question from the Claude Cookbook's RAG (retrieval augmented generation) guide of July 2, 2024, whose knowledge base was the Claude documentation of the day. The judge model in that run, Claude 3.5 Sonnet, marked the generated answer correct because it named the same model as the expected answer.